**Q: How long is the Claude Academy creative AI course? Do I get anything at the end?**

The Claude Academy course "AI Fluency for creative work" takes 5 hours and is divided into 8 lessons. There is 1 quiz, which comes at the conclusion of the course. Complete that quiz and you earn a completion badge. When you plan your time, budget for all eight lessons plus the course quiz, because the quiz is the step that earns the badge.